**Q: I pointed the Claude Security plugin at a handful of files and the report mentions "small-scope". What did it do differently?**

The scan collapsed to a lighter shape. In the Claude Security plugin for Claude Code, a scoped scan with a small scope at medium effort can run in a proportionate single-researcher shape rather than the full component matrix. When that happens, `coverage.collapsed` is `"small-scope"`, and the Coverage section of `CLAUDE-SECURITY-RESULTS.md` must say so and give `coverage.scopeFiles`. The plugin's report spec describes this run as "a fast targeted pass, still panel-verified, not an exhaustive read." The findings have therefore still gone through the verification panel, but the run should not be taken as an exhaustive reading of the scope.